Tomás is a freelance translator with a personal Claude Pro subscription. He wants a backup of his chats, and a friend who runs a company account told him to look under "Organization settings" for an export button.

The friend's advice describes the organization data export, which pulls conversation and user data for a whole company. That export belongs only to Primary Owners of Team and Enterprise plans, so it isn't the route for Tomás. People who use Claude as individuals on a Free, Pro, Max, or Ultra plan have a separate process for getting their own data. It's covered in the Claude Help Center article "Export your Claude data" at https://support.claude.com/en/articles/9450526, and those are the steps that apply to his Pro account.